Not every number worth reporting can be rebuilt from individual eval rows. A run may record a single training score for each variant in `summary.json` with nothing per example behind it. The Claude API skill's hillclimb renderer computes aggregates from example results, so a figure like `train_score` needs another place in the state. Schema v2 provides `variants[].metrics` for this case. Its values apply only to metrics that no example lists under `scores`.